`docker stop "$OLD"` and `docker rm "$OLD"` run only after the second tunnel client logs `relay authenticated` during a Docker Compose connect token switch for a Claude Enterprise MCP tunnel. `OLD` and `NEW` hold the container IDs of the original and second clients, set earlier in the same shell.

```bash
sleep 5; docker logs "${NEW:?}" 2>&1 | grep "at capacity" ||
  { docker logs "$NEW" 2>&1 | grep "relay authenticated" && docker stop "$OLD" && docker rm "$OLD"; }
```

If nothing prints, run the command again. If it prints nothing a second time, or prints `at capacity`, remove the second tunnel client.